**Q: My understanding is that Canopy's roadmap lets you draw dependency lines between epics right away. Correct?**

Not as specified. In the Canopy build plan (`prompts/canopy/BUILD_PLAN.md` in Anthropic's archived `anthropics/riv2025-long-horizon-coding-agent-demo` repository), drawing dependency lines between epics is marked as a "future feature".

The roadmap view of this JIRA-like app is a horizontal timeline on which each epic appears as a horizontal bar. A bar's length equals the epic's duration, from its start to its due date. Dragging a bar adjusts the dates, and resizing a bar's ends changes the duration. The timeline zooms at four levels: day, week, month and quarter.